Claude Haiku 5.5 enters the picture for a customer support chatbot when speed remains a problem. The usual starting model is Claude Opus 5.6, and the first fix for slow replies is a lower effort level. Retrieval-augmented generation (RAG), tool use or long prompts can keep replies too slow even after that change, and Claude Haiku 5.5 is then the model to try. It runs fastest at `low` effort, a setting that suits chat and short tool tasks.